**I'd like to hand part of the prep document to my client after the review. Does the skill do anything about that?**

It recommends a check first. The `/pre-meeting` skill in Claude for Financial Advisors tells Claude to flag compliance-sensitive content and, if the prep document will be shared with the client, to recommend running the client-facing excerpts through the `/compliance` skill. The recommendation applies whether the whole document or only an excerpt is being shared. Claude does not send anything to the client under `/pre-meeting`: the document is for the advisor, and sharing it is the advisor's call, through their normal workflow.